**Changing a Claude Workspace with a gcloud access token**

A team that uses Claude on Google Cloud (Anthropic managed) can alter a Workspace's settings by authenticating with a token that gcloud prints. The token goes in the `Authorization` header as a bearer value, next to `anthropic-version: 2026-10-21` and `Content-Type: application/json`. This curl example sets the Workspace's display color:

```bash
curl https://claude.googleapis.com/v1/projects/$ANTHROPIC_GOOGLE_CLOUD_PROJECT/locations/global/claudeOrganization/invoke/v1/organizations/workspaces/$WORKSPACE_ID \
    -H "Authorization: Bearer $(gcloud auth application-default print-access-token)" \
    -H 'anthropic-version: 2026-10-21' \
    -H 'Content-Type: application/json' \
    -d '{"display_color": "#6C5BB9"}'
```

That URL is the Google Cloud address of the beta Update Workspace endpoint.